A raw `IO` descriptor is an accepted value for file upload parameters in the Anthropic Ruby SDK, such as the `file:` argument of `anthropic.files.upload`. Passing one disables retries for the upload. The library can't determine whether the descriptor refers to a file or to a pipe, and a pipe cannot be rewound to send its data again.